**Treating one team differently, then undoing it**

To give the design group in a Claude Enterprise organization its own access to a plugin, first find the group's ID, which starts with `rbac_group_`. A key with `read:rbac_groups` gets it from `GET /v1/organizations/rbac_groups`. Creating the exception and later dropping it, so that the group goes back to the organization's value, are write operations under `write:plugins`. In the Plugins API they are `POST` and `DELETE` on `/v1/organizations/plugins/{plugin_id}/installation_settings/{target}`, with the group's ID filling in `{target}`.